# How to enter per-region rates in a Claude apps gateway

Contracted prices can differ from one region to another. The Claude apps gateway handles that through `pricing.overrides` in `gateway.yaml`, where each row replaces list price for a single model on a single upstream (a configured inference destination).

**1. Name an upstream for each region.** A row's `upstream` field takes an `upstreams[].name` value, so regions are priced separately by giving each its own named upstream, such as `bedrock-eu`, and writing one row per upstream.

**2. Fill in `model`.** A built-in ID such as `claude-sonnet-4-6` covers every dated form, regional Amazon Bedrock form, or Google Cloud's Agent Platform form that the spend meter prices as that model. Anything else, for instance an alias or an inference-profile ARN, is compared without regard to case against the ID the client sent or the string sent upstream.

**3. Supply all five rates**, in USD per million tokens: `input`, `output`, `cache_read`, `cache_write_5m` and `cache_write_1h`. One shortcut exists: the legacy `cache_write` key fills whichever cache write rate is unset. On a gateway older than Claude Code v2.1.334, write `cache_write` in place of the two newer keys, as this row does:

```yaml
pricing:
  overrides:
    - upstream: bedrock-eu
      model: claude-sonnet-4-6
      input: 3.30
      output: 16.50
      cache_read: 0.33
      cache_write: 4.125
```

**4. Add long-prompt rates for Haiku 5.5 if you need them.** Its row can carry a `long_prompt` block containing `above_prompt_tokens: 100000` plus `input`, `output`, `cache_read`, `cache_write_5m` and `cache_write_1h`. That block needs Claude Code v2.1.334 or later.

**5. Restart the gateway.** The file is read once, at startup, with `claude gateway --config /path/to/gateway.yaml`.